Is a beta endpoint required to run Agent Skills from Java? It is not, and the ordinary `client.messages()` path of the Claude API handles the request. A developer using the Anthropic Java SDK builds that request with `SkillParams`, `ContainerParams` and the code execution tool class `CodeExecutionTool20260521`. Fetching what the skill produced is a separate call that takes the file's id:

```java
client.files().download(fileId);
```